The change digest at a translation agency reports that dozens of client websites vanished overnight from Claude's Slack configuration, yet nobody removed anything. The digest treats each logged list of sites as complete.

In Claude Tag's Activity Feed events `ccr_agent_proxy_rule_created` and `ccr_agent_proxy_rule_updated`, the `hosts` field holds the hosts of the domain entry in a Bundle. A long list can be cut, and `hosts_truncated` is then `true`. The digest should check that flag before reporting a missing host as removed, and read the domain entry itself for the current list.

An empty `hosts` field can have another cause. If the organization uses a customer-managed encryption key, or couldn't be checked for one, the event keeps its IDs but `hosts` is empty whatever the change was. The feed records these events while the Compliance API is on. The Claude Tag API is in beta for Claude Enterprise organizations only.